An assistant built on Claude Fable 5.2 needs new instructions halfway through a session. Rewriting the top-level `system` prompt would alter content already sent, and preserved thinking on that model responds to such an edit by dropping later `thinking` blocks or failing the request. The Claude API has a supported way to change instructions partway through: mid-conversation system messages, which use `role: "system"` and `clear_at`.